An election-results charting service runs code through Claude for newsrooms and wants to know how much traffic arrives without a newsroom's label. Each label is a user profile ID. On the Claude API and Claude Models on Google Cloud (Anthropic managed), the beta Usage and Cost Analytics API measures this: the usage endpoint called with `group_by[]=user_profile_id` returns a row per profile with usage, plus one `null` row for usage naming none.

That `null` row can mislead in two ways. It also holds usage that isn't a request, such as code execution container time. Grouping by `product` as well, and ignoring rows whose `product` is `null`, separates that out.

A report with nothing but the `null` row might be leaving out the service's user profiles. The developer then checks differently: counting in application logs, testing paths with a malformed ID, using the Console **Logs** page, or asking the account team.